**Reply to a colleague: "Which fields do I get from the Activity Feed?"**

Hi Priya,

You asked what the Compliance API Activity Feed returns and why your test query looked thin. This is the body of a `GET /v1/compliance/activities?limit=1` call:

```json
{
  "data": [
    {
      "id": "activity_01DeFgHjKmNpQrStUvWxYzAb",
      "created_at": "2026-04-10T08:09:10Z",
      "organization_id": "org_01Wv6QeBcDfGhJkLmNpQrSt8",
      "organization_uuid": "abcdef01-2345-6789-abcd-ef0123456789",
      "actor": {
        "type": "user_actor",
        "email_address": "user@example.com",
        "user_id": "user_01TuVwXyZaBcDeFgH2JkLmN4",
        "ip_address": "192.0.2.34",
        "user_agent": "Mozilla/5.0..."
      },
      "type": "claude_chat_created",
      "claude_chat_id": "claude_chat_01CdEfGhJkMnPqRsTuVwXyZa",
      "claude_project_id": "claude_proj_01KGp4eZNug9ri4kE35RSppq"
    }
  ],
  "has_more": true,
  "first_id": "activity_01DeFgHjKmNpQrStUvWxYzAb",
  "last_id": "activity_01DeFgHjKmNpQrStUvWxYzAb"
}
```

Activities live in `data`, and the three fields after it exist for paging. This entry records a new chat, so it names the chat and the project, and its `user_actor` gives the person's email address, user ID, IP address, and user agent.

Your missing sign-ins come from the filter. You passed `organization_ids[]`, and a request with that parameter leaves out activities that belong to an account. To read one organization's sign-ins and sign-outs, switch to a key restricted to that organization. The same bracket form, repeated once for each value, also applies to `activity_types[]` and `actor_ids[]`.

Give a test action a minute before you look for it, since activities become queryable within 1 minute of occurring. Allow more time for Security posture activities and for some `ccr_session_deleted` activities.

You also mentioned the team on Claude Platform on AWS. They call the feed through that platform's base URL with its credentials, not with a key. The same holds on Claude Models on Google Cloud (Anthropic managed).